"Leave room in the output limit" is the adaptive thinking best practice that concerns `max_tokens` in the Claude Messages API. With adaptive thinking, Claude determines how long to reason on each request, and the effort setting controls how readily and deeply it does so. At `high`, `xhigh`, and `max` effort, Claude is more likely to use all of `max_tokens`, so requests at those levels need headroom. At `max`, thinking has no length limit apart from `max_tokens`.